`/linear-webhook` is the inbound route of the Linear × Claude Managed Agents quickstart in anthropics/claude-quickstarts. When someone @mentions the agent in Linear, the request hits this route, which calls `sessions.create` with routing metadata and returns 200. After that, Claude runs to idle on Anthropic infrastructure. The code for `sessions.create` and for the `user.message`, together with the routing metadata, is in `src/agent.ts`.